Sessions that Tomás's support staff start from a channel log a different result than the ones developers start in the browser, and he is about to rebuild his runner image. He administers a Claude Code self-hosted environment (public beta on Team and Enterprise plans), and the channel sessions are Claude Tag sessions, started in a scope that an Owner routed to the environment.

Their `auto mode server check` lines, logged with Claude Code v2.1.341 or later on runner and session, end in `off reason=anthropic` or `off reason=set_by_server`. Claude Tag sessions can go without auto mode's server-side classifier review when Anthropic hasn't turned it on for them. That is the case for Tomás's organization, so he leaves his setup as it is. In any other case, those reasons call for testing again later and reporting an issue with the session's ID if the reason repeats.